**Q: When the Claude API returns a 529 or a 500, does my application see it immediately, or does something try again first?**

If you call the Claude API through an Anthropic SDK, the SDK tries again first. It retries 429 (rate limit) and 5xx (server-side) errors automatically with exponential backoff, meaning the wait grows between attempts. The default is `max_retries=2`. To change the number of attempts, set the `max_retries` option rather than writing your own loop around the SDK.

Retrying has one limit. A 429 can also mean your organization hit its usage tier's monthly spend cap. That response carries no `retry-after` header, and retries keep failing until access resumes, whatever value `max_retries` has. On the Messages API, `error.details.error_code` is `enforced_spend_limit_reached` in that case.